Version 0.0.17 of the Python Claude Code SDK, the library renamed the Claude Agent SDK in 0.1.0, removed the SDK's dependency on asyncio. The stated purpose of the removal was compatibility with Trio. This release came directly after 0.0.16, which had introduced `ClaudeSDKClient` for bidirectional streaming conversation, and before 0.0.18, which added the `settings` option.